**Q: Where did `tasks/list` go? I can't find a way to enumerate tasks in the MCP Tasks extension.**

The Model Context Protocol Tasks extension (SEP-2663, created 2026-04-27) has no `tasks/list` method. It defines `tasks/get`, `tasks/update` and `tasks/cancel`.

The absence has a security benefit: with no listing method, a server cannot inadvertently leak the existence of one caller's tasks to another caller. SEP-2663 counts this as an improvement over the `2025-11-25` tasks specification, in which a poorly scoped list could expose unrelated task IDs. The `tasks/list` method belongs to that legacy experimental flow, where servers use it, if supported, under protocol version `2025-11-25` with the `tasks.*` capability.